During a late-night troubleshooting session, an engineer at a fitness-coaching app pasted a full Microsoft Entra token into a public forum thread. The app runs on Azure Container Apps and uses such tokens to obtain Claude API access. Deleting the post does not undo the copies, and Azure offers no way to force an early refresh of a managed identity token.

In Workload Identity Federation, the response to a leak is to disable the federation rule, the Anthropic resource that matches the token's claims. Waiting for expiry is risky: managed identity issuers run with `max_jwt_lifetime_seconds: 86400`, and a longer accepted lifetime keeps a leaked token exchangeable for longer.

Rule scope also matters. A tight match on `oid`, the managed identity's object ID, limits which identities are able to exchange a token at all.